Parsing the wrong piece of a response is a real risk when a Claude API request both searches the web and asks for schema-shaped JSON. Claude Opus 5.6 may write something before or around its search, and that earlier content can itself be JSON, while the answer to use comes in the final `text` block. Python and TypeScript SDK parse helpers take the first such block instead. For any request that pairs server tools with `output_config.format`, skip those helpers and call `client.messages.create()`.